**I maintain a small project and was browsing Anthropic's claude-cookbooks repo for ideas. My impression is that their `review-issue` command wants Claude to turn down proposals plainly, without brushing people off. Have I got that right?**

Yes. The Response Tone Guidelines in `.claude/commands/review-issue.md`, a command that has Claude review a GitHub issue and draft a reply, say: "Be direct but not dismissive when declining proposals." A cookbook proposal is an issue suggesting new content or a significant addition to the repository.

The guidelines also tell Claude to "Provide actionable next steps when possible," so a contributor should leave with something concrete to do where such a step exists. The command's sample decline shows both: it states clearly that the cookbooks focus on Claude's native API capabilities, then lists questions around which the contributor could reframe the idea.